Setting `ANTHROPIC_BASE_URL` or passing `--base-url` won't redirect command-line requests for Claude Models on Google Cloud (Anthropic managed), just as the variable doesn't redirect the SDK client. Authentication on the command line is equally fixed: there is no way to plug in a token provider or credentials object, or to turn authentication off, and the token always comes from Application Default Credentials. Both rules describe the `ant` CLI.